When winning new customers is expensive, a financial institution that loses loyal ones to clunky processes takes a double hit, Anthropic argues. People who can split a dinner bill on their phones in an instant but wait days for a new account are not being unreasonable in this view; their yardstick is all the other digital services they use, and every point of friction moves them closer to a competitor. Anthropic sets out this reasoning in its financial services guide to building autonomous AI agents.